# Support ticket: system messages and tool changes on Amazon Bedrock

**Customer:** Our Claude drafting assistant runs on Amazon Bedrock. Halfway through a long session it sometimes learns a new house-style rule. Today we rewrite the top-level `system` field, and our cache hits disappear. Should we paste the rule into the next user message?

**Support:** The Messages API has a better option. Append a message with `role` set to `"system"` to `messages` where the rule starts to apply. This is a mid-conversation system message, and it beats both approaches you mention. Rewriting `system` alters the very beginning of the prompt and invalidates the cache for everything after it, while an appended message leaves that beginning untouched, so the next request still reads it from cache. Text in a user message is ordinary user text, whereas the appended message is applied as a system instruction.

**Customer:** Is it usable on Bedrock? We call `bedrock-runtime` through Converse.

**Support:** The feature is stable on Amazon Bedrock, but `bedrock-runtime` supports it through InvokeModel only. Converse does not support it. The other platforms where it is stable are the Claude API, Claude Platform on AWS, Microsoft Foundry, and Claude Models on Google Cloud in both the Anthropic managed and Google managed forms.

**Customer:** We also want to change which tools are offered between turns. A colleague on the Claude API sends `inline-tools-2026-09-15`.

**Support:** Tool changes are in beta, and the header depends on the platform. Your colleague's choice is right there, because that header is the one to send wherever both are accepted. It is unsupported on Amazon Bedrock and on Google managed Google Cloud. Send `mid-conversation-tool-changes-2026-07-01` instead. It covers Amazon Bedrock, the Claude API, Claude Platform on AWS, both Google Cloud variants and Microsoft Foundry.